**Wealthbox plugin for Claude**

The Wealthbox plugin is listed in the Claude marketplace on claude.com and provides advisor workflows for Wealthbox CRM. Its listing names five areas of work: onboarding data orchestration, client service request tracking, recommendation and suitability records, client meeting preparation, and identifying clients affected by external changes. The marketplace page offers an "Add to Claude" link.